What should code do if the header carrying `thinking-binding-controls-2026-08-01` is refused? The beta enables thinking block-binding controls, meaning `thinking.block_binding` with `input_transformations`. No account is exempt from the history-editing enforcement on Claude Mythos 5.2, Claude Fable 5.2, Claude Sonnet 5.6 or Claude Opus 5.6. On any platform that rejects the header, the alternative approach is strip-and-retry.